Two configuration files in a dog-grooming booking bot name the model differently: one holds a short string, the other a longer one ending in a date. A new hire wonders whether the bot is accidentally calling two models.

Both strings point to Claude Opus 4.5 on the Claude API. The full model ID is `claude-opus-4-5-20251101`, and `claude-opus-4-5` is its alias, a shorter name for the same model.

```
Model ID: claude-opus-4-5-20251101
Alias:    claude-opus-4-5
```

These values apply to the Claude API; some other platforms, such as Amazon Bedrock, spell the ID differently. The new hire should also note that Claude Opus 4.5 is deprecated and retires on January 22, 2027, with Claude Opus 5.6 as the recommended replacement, so both files will need updating before then.